What should the identifier behind each chat button look like? Amara, who maintains the help desk bot for a university IT team, faced that question while adding buttons to Zoom message cards: one to approve, one to reject, and one to open a particular ticket.

A routing tip in the button-actions example of the Zoom plugin's team-chat skill, found in Anthropic's knowledge-work-plugins repository on GitHub, recommends stable action IDs. An action ID is the `value` attached to a button. It matters because, in the Zoom Chatbot API, a click sends `interactive_message_actions` to the app's webhook, and the handler routes on that `value`. The example gives three IDs:

```
approve_request
reject_request
open_ticket:123
```

The first two name an action alone, while the third adds a number after a colon. Amara can assign these to her three buttons and have her handler branch on them.